# Two tickets, one credential: editing a Claude Tag `bearer` credential in Python

An administrator maintains the "Billing API" credential in a Claude Tag Bundle, which lets Claude call `billing.example.com` from Slack. It has the `bearer` type, meaning a key or token sent in an HTTP header. She uses the Claude Tag API (beta, Claude Enterprise organizations only).

**Ticket 1: swap in a new key.** She reads the credential first. Its hosts and settings, including a token endpoint if it has one, carry over to the new secret, and a coworker may have edited them since she last looked. Once the values check out, she sends the update:

```python
import os
import anthropic

client = anthropic.Anthropic()
credentials = client.beta.organization.claude_tag.bundles.credentials

current = credentials.retrieve(
    "apc_01SvpyRQK3nN6eH9uhRA7n1q",
    bundle_id="capp_011CZkZjLP1cWxj5EtMmdgbq",
)
print(current)  # review hosts and settings before continuing

secret = os.environ["NEW_BILLING_API_KEY"]
credentials.update(
    "apc_01SvpyRQK3nN6eH9uhRA7n1q",
    bundle_id="capp_011CZkZjLP1cWxj5EtMmdgbq",
    auth={
        "type": "bearer",
        "headers": [{"name": "Authorization", "value": f"Bearer {secret}"}],
    },
)
```

The request omits the name, hosts and paths, so all three stay as stored. The `headers` list has to contain every header that the credential needs. This service needs only `Authorization`.

**Ticket 2: allow a second host, `invoices.example.com`.** An update can change a credential's name, hosts or paths as well as its secret, and two rules shape this one. A list sent in an update overwrites the stored list, so she names both hosts to keep `billing.example.com`. Adding a host is also among the updates that must carry the secret, so she fetches the current key from her secrets manager and includes it in the same request.